A Claude user who needs a person at Anthropic to look into a problem can get that help on a Pro, Max or Ultra subscription, as an owner of a Team or Enterprise plan, or as a Console Admin. The people who step in are Anthropic's Product Support team, and they respond in the support messenger. These same users can also read every help article and chat with the AI support bot, which is called Fin.